Code that selected skills by wildcard stopped connecting after an upgrade to version 0.2.129 of the Claude Agent SDK for Python. That release rejected `*` and `:*` inside skill names with a `ValueError`, which broke configurations such as the one below.

```python
options = ClaudeAgentOptions(skills=["plugin:*"])  # ValueError at connect time
```

The bare form `skills=["*"]` failed in the same way. Either pattern should be rewritten: add a `Skill(...)` rule to `allowed_tools`, or pass the string `"all"` in place of a list, as in `ClaudeAgentOptions(skills="all")`.